**Why a Java stream can end while data is still arriving**

A stream from the Claude API that cuts off at 30 seconds, though it was still delivering output, may have hit a limit on total duration. In the Anthropic Java SDK, a value such as the following bounds the full request, streamed portion included:

```java
Duration.ofSeconds(30)
```

The setting to check is the whole-request `timeout`, because it ends any stream running longer than its duration.